**The roughly 10-second cutoff after an unlink**

About 10 seconds is the typical time within which new requests that bill a customer stop after an unlink in Linked billing (Claude Platform OAuth, beta). The figure applies no matter who unlinked, whether your organization or the customer. It covers new requests only. Any request that is already running goes on to finish, and the customer is billed for it.